**Reading what happened in one thread of a Bedrock session**

To retrieve the events of one thread inside a Claude Managed Agents session on Amazon Bedrock, send a GET request to a path that holds the session's ID first and the thread's ID second:

```
GET /anthropic/v1/sessions/{session_id}/threads/{thread_id}/events
```

Each request covers only the thread given in the path. This operation belongs to the beta API, where it is called List Session Thread Events (Amazon Bedrock).